**Required coverage, flexible wording**

Two parts of a Claude memory handler have different levels of freedom. Supporting all the commands is mandatory. Matching Anthropic's message text is only recommended. You could replace "File created successfully at: {path}" with a phrase of your own, since Claude 4 and later models read the text of the tool result as you send it. To decide which operation to perform, the handler looks at one place: the `command` field in the `input` of the `tool_use` block that the memory tool (`memory_20250818`) produces.